**How should Claude work in channels with guests** is a per-scope Claude Tag setting that changes the default under which Claude is disabled in any channel that includes a Slack guest. It also decides whether Claude answers in Slack Connect channels, those shared with another company. Find it in the **Access** group on the **Advanced** tab of the **Slack** page and of each workspace's and channel's page under **Claude's access > Channels**.